`"jwks": { "type": "discovery" }` sets discovery mode on an Anthropic federation issuer, the mode used for Okta in Claude API Workload Identity Federation. Anthropic reads Okta's `.well-known/openid-configuration` document and fetches the JSON Web Key Set (JWKS) from the `jwks_uri` advertised there. The `issuer_url` is the URL of the Okta custom authorization server.

```json
{
  "name": "okta-prod",
  "issuer_url": "https://acme.okta.com/oauth2/aus1a2b3c4d5e6f7g8h9",
  "jwks": { "type": "discovery" }
}
```